Halfway through the Claude Academy course "Claude with Amazon Bedrock", Owen, a data analyst learning Python, has filled in the code that connects his app to the tool-providing server. He wants proof that the connection works before he starts the whole application and asks Claude anything.

The file he edited, `mcp_client.py`, holds the MCP client, the component that communicates with the MCP server where the tools live. A simple test harness sits at the bottom of that file, and running the file directly starts it:

```bash
uv run mcp_client.py
```

The harness connects to the MCP server and prints the available tools. Owen should see his tool definitions in the output, including their names, descriptions and input schemas. This harness belongs to the course project's client file, so the command applies to that project.